Passengers on an island ferry use a kiosk that asks Claude for sightseeing tips. Mid-crossing the link times out, and the Python program crashes even though it catches `anthropic.APIStatusError`.

That class covers error responses from the Claude API. A timeout or network failure yields no response at all, so the Anthropic Python SDK raises `anthropic.APIConnectionError` instead. The kiosk needs both branches, with `APIStatusError` last as the catch-all for responses that no narrower branch handled. Use the latest version of the SDK.

```python
client = anthropic.Anthropic()

try:
    client.messages.create(
        model="claude-opus-5-6",
        max_tokens=1024,
        messages=[{"role": "user", "content": "What can I see near the harbor?"}],
    )
except anthropic.APIConnectionError:
    print("No connection")
except anthropic.APIStatusError as e:
    print(e.status_code, e.api_message)
```

Streaming brings a caveat. When the connection breaks partway through a stream, no error event is delivered, and the `APIConnectionError` branch might not catch the failure. The SDK error types reference shows what does.